"What do pupils usually get wrong here, and what should they already know?" A private maths tutor asks this before each new topic, and she would like Claude to have curriculum-based material for answering it.

The Oak National Academy connector for Claude makes that kind of content available. According to its Claude marketplace listing, the Oak content that Claude can draw on includes keywords, common misconceptions, prior knowledge requirements, high-quality explanations, quiz questions and cross-phase topics, and more besides. Common misconceptions address her first question, and prior knowledge requirements address her second.

After connecting Oak with "Add to Claude," she can ask about a topic from England's national curriculum at Key Stages 1 to 4. Claude will not always use Oak's content, so the listing advises checking carefully that the result suits her pupils.